Locating the plant's profile and rates comes first when Claude consolidates data in Claude for Manufacturing. The profile is read at `profile_path` and any rate at `rates_path`, after the `setup_page_first` step has been done. All of this follows a run of the setup script:

```
python3 -I <this skill's folder>/../../shared/scripts/plant_setup.py find
```

The working directory stays the task's own folder, since changing directory into the plugin is ruled out. These instructions open the inputs of Anthropic's `data-consolidate` skill.